All five documented Claude API headers (`Content-Type`, `x-api-key`, `anthropic-version`, `anthropic-beta` and `anthropic-workspace-id`) are needed together on a raw HTTP request under three conditions. The request uses a beta feature, its key is scoped to the whole organization, and it is not an Admin API request, since those refuse the workspace header. The beta ID below is the one for refusal fallbacks, and `wrkspc_...` stands for a real workspace ID.

```bash
-H "Content-Type: application/json" \
-H "x-api-key: $ANTHROPIC_API_KEY" \
-H "anthropic-version: 2026-10-21" \
-H "anthropic-beta: server-side-fallback-2026-07-01" \
-H "anthropic-workspace-id: wrkspc_..."
```